**Q: Our repo's project settings define `httpProxyPort` and `allowUnixSockets` for the Claude Code sandbox, and lately they have no effect. We run with `CLAUDE_CODE_SUBPROCESS_ENV_SCRUB=1`. Related?**

Yes. Claude Code 2.1.359, released January 5, 2027, changed `CLAUDE_CODE_SUBPROCESS_ENV_SCRUB=1` to ignore sandbox settings such as `allowUnixSockets` and `httpProxyPort` when they are in project or local settings. Moving them from project settings to local settings won't help, because both are ignored.

Move them to one of these three places:

- your user settings
- settings passed with `--settings`
- managed settings

Those two names are examples, so check your project and local settings for similar sandbox settings that also need to move.